**What files should my eval runner actually produce? I'm following the `/claude-api build-eval` workflow for a Claude app.**

Each run in that workflow's default layout produces two main outputs and one sidecar. The first is `results.jsonl`, which holds the per-case scores. The second is a set of transcripts named `traces/<id>_rep<k>.json`, where `<id>` is the case and `<k>` is the repetition number. The sidecar, `errors.jsonl`, collects attempts that failed before producing any output that could be scored.

When you start fresh, the runner writes to a `baseline` directory, where `<flow>` is the name of the flow being evaluated:

```
.claude/hillclimb/<flow>/baseline/
  results.jsonl
  errors.jsonl
  traces/<id>_rep<k>.json
```

An existing layout that you like can stay, provided each case carries its transcript, `usage`, cost and grade from the same model call.